Counsel for a franchisee believes the other side unfairly blocked his client from getting what the deal promised. The claim-chart skill in Anthropic's claude-for-legal repository has a baseline template for breach of the implied covenant of good faith and fair dealing, based on Restatement (Second) of Contracts § 205 and CACI 325. It lists five elements: a contract existed; the plaintiff did all or substantially all that it required; all conditions for the defendant's performance occurred; the defendant unfairly interfered with the plaintiff's right to the contract's benefits; and the plaintiff was harmed. According to the template, most states recognize the claim, but New York does not treat it as an independent tort, limiting it to the insurance context. California requires a contract and treats the claim as separate from breach of contract. Local law controls.